When the Claude Agent SDK for Python must stop its CLI while that CLI is still running, the event is recorded in the logs as a warning. A developer who sees the warning knows that the CLI had not finished by the time the SDK stopped it. This logging behavior began with SDK version 0.2.194.